When someone is injured, is having a medical emergency, or faces immediate physical danger, the right step is to call emergency services or head to the closest emergency room. The number is 911 in Canada and the United States, and 112 across much of Europe. This applies even if Claude has displayed a helpline or safety plan, because the crisis support resources in Claude do not cover those emergencies.